**I pictured Anthropic invoicing us and then us re-invoicing the client. Is that how Linked billing settles up?**

No, the charge doesn't pass through you. Linked billing is the beta Claude Platform OAuth feature that lets a customer pay for Claude usage in your product. When your back end marks a Claude API request as paid by the customer, Anthropic bills that request to the customer's Claude organization instead of yours. The price follows the payer too: the customer's own rates apply. If your client or its finance team wants the details of how customers are charged, send them to the Linked Billing Beta Terms at https://www.anthropic.com/legal/linked-billing-terms.